**A trade-show banner in a gray area**

Before an industry fair, a maker of farm-management software mocks up a booth banner that sets "Claude Agent" in large type beside the company's smaller logo. The wording is on the allowed list for partners using Claude Managed Agents (beta). Still, the developer cannot tell whether the layout makes the product look like Anthropic's own, and an internal vote splits evenly.

The branding guidelines say that a partner's product should maintain its own branding and not appear to be Claude Code, Claude Cowork, or any other Anthropic product. For questions about branding compliance, the contact is the Anthropic sales team at https://www.anthropic.com/contact-sales.

Instead of settling the matter by vote, the developer sends the question to the sales team before the banner goes to print.